**Q: I assumed each test case in a prompt evaluation needed lots of fields. What format does the dataset take in Claude Academy's "Building with the Claude API" course?**

The dataset that the course generates for its AWS code prompt is simpler than that. It is an array of JSON objects, and each object contains a `"task"` property describing what Claude should accomplish:

```json
[
  {
    "task": "Create a Python function to extract the AWS account ID from an ARN"
  }
]
```

More task objects follow in the same array. Each one is an input that gets fed into the prompt under evaluation, which in this example helps users write Python code, JSON configuration files and regular expressions for AWS. The prompt is run for each input and the results are analyzed.